Times New Roman is the default font for every document in one of Anthropic's equity research workflows, unless the user asks for something else. The same workflow names JPMorgan, Goldman Sachs and Morgan Stanley format as the institutional standards that it says its first-time coverage reports follow. Both statements come from the initiating-coverage skill, which is published in the anthropics/financial-services repository on GitHub.